**What do I get back from a Claude Tag catch-up prompt?**

*If I ask Claude Tag to catch me up in Slack, does the output change depending on how I ask, or is it always the same kind of thing?*

The kind of result stays constant: a catch-up prompt always produces a summary of what was said in Slack. Your wording decides how often it arrives. A message like `@Claude summarize what I missed last week, grouped by topic.` returns the summary once. A message that names a schedule, such as `@Claude every weekday at 9am, post a summary of open threads in this channel and anything that looks like it's waiting on someone.`, returns it each weekday morning. If you want the catch-up to become a doc or a ticket, Claude Tag treats that as a separate use case.